A team testing many latency changes on a Claude API workload finds that the plan has grown past what was approved. It goes back to the user with the parts that fit and the parts that would be dropped; if no one is around to answer, it trims the plan to size and notes the cut in the report. Outgrowing the approval is the only reason to go back. The approval in question is the measured search's budget for measuring, which may cover the entire plan or a reduced one that lists its omissions.